**Huge codebase, limited time. Where do I point an AI security scan first?**

Rank the code by exposure. Anthropic's guidance "Preparing your security program for AI-accelerated offense" says to begin with three kinds: code that parses untrusted input, code that enforces an authentication or authorization decision, and code reachable from the internet. A finding on those paths is the most likely to matter. Legacy code belongs in the scan too, meaning code that predates your current review practices or whose original authors have moved on. Anthropic notes that such code has often had the least recent scrutiny, which makes it the place with the most to gain from a fresh pass.